# Cross-language cheat sheet: networking fields for Claude Managed Agents cloud environments

Teams that call Claude Managed Agents (beta) from several SDKs meet the same fields under different spellings.

| Field | Java | PHP | C# | Go |
| --- | --- | --- | --- | --- |
| `networking` | `networking` | `networking` | `Networking` | `Networking` |
| `allowed_hosts` | `allowedHosts` | `allowedHosts` | `AllowedHosts` | `AllowedHosts` |
| `allow_package_managers` | `allowPackageManagers` | `allowPackageManagers` | `AllowPackageManagers` | `AllowPackageManagers` |
| `allow_mcp_servers` | `allowMcpServers` | `allowMCPServers` | `AllowMcpServers` | `AllowMCPServers` |
| `mcp_servers` | `mcpServers` | `mcpServers` | `McpServers` | `MCPServers` |

**`networking`:** Send it on every environment create request with type `limited`. Omitting it might produce `unrestricted`. In Python the config looks like this:

```python
config={
    "type": "cloud",
    "networking": {"type": "limited", "allowed_hosts": ["help.example.com"]},
}
```

**`allowed_hosts`:** Sandbox code may send any request to the hosts named here, except Go's module services. Name only what the agent needs.

**`allow_package_managers`:** This opens the package manager hosts, among them every repository and path on `github.com`, `gitlab.com`, and `bitbucket.org`. Anyone can publish there, and sandbox code can upload there. Keep it `false` unless the environment's `packages` (C#, Go: `Packages`) setting lists packages, which requires `true`.

**`allow_mcp_servers`:** No host opens to sandbox code, because Managed Agents connects to MCP servers from Anthropic's servers. It is off by default and should stay off. Put the host of each MCP server that you operate or trust in `allowed_hosts`, knowing that sandbox code can then reach that host too.

**`mcp_servers`:** While `allow_mcp_servers` is off, an unlisted MCP host causes session creation to be rejected. A session update that changes this field goes through the same check.